**Memo to a new teammate: our two ways of steering Claude mid-session**

You will work on two services, and they deliver new system instructions differently.

The ticket summarizer uses the Claude Messages API. When an instruction becomes relevant partway through a conversation, we append a message with `role` `"system"` to `messages` at the point where it should begin to apply. This leaves the cached prefix unchanged, whereas editing the top-level `system` field would invalidate the cache for everything after it.

The operations agent runs on Claude Managed Agents. Its own `system` field cannot change during a session. To add an instruction, send a `system.message` event. The instruction governs that turn and every turn after it, so write it as a standing rule.

Both services can use the feature on the Claude API and on Claude Models on Google Cloud (Anthropic managed). Those two platforms offer it through the Messages API and Managed Agents alike, and the same 13 models appear for both products:

- Claude Fable 5, Claude Fable 5.1 and Claude Fable 5.2
- Claude Mythos 5, Claude Mythos 5.1 and Claude Mythos 5.2
- Claude Opus 4.8, Claude Opus 5, Claude Opus 5.5 and Claude Opus 5.6
- Claude Sonnet 5.5 and Claude Sonnet 5.6
- Claude Haiku 5.5

Check that list before you change a model, because support is limited to select models. With an unsupported one, the choices are to migrate or to use the top-level `system` field.

On data handling, mid-conversation system messages are eligible for HIPAA readiness and for zero data retention, with restrictions on the latter for Covered Models.